**Quick check: transcript storage set to internal on an Anthropic workspace means no transcript copies get made at all?**

Yes. For `inference_data_privacy.transcripts_storage` in the Anthropic Terraform provider's `anthropic_beta_workspace` data source, `internal` means no External Storage, so no copies are made. With `external`, copies of the workspace's transcripts and its cases (Anthropic's safety findings about those transcripts) are sent to the External Storage that `external_storage_id` names. The same word has a different effect under the sibling attribute `safeguards_storage`, where `internal` sends the data retained by Anthropic's safeguards systems to Anthropic's storage or, on a cloud provider's platform, to that provider's storage. A recent change to either may not have taken effect yet.